**I've written proposals for years, and the numbers section is always the slow part. I take it the Automations.app plugin for Claude handles quotes and milestone invoices as well as prose?**

That's right. Automations.app's Proposal & eSign Proposals plugin in the Claude marketplace has a component for this called `pricing-and-proposal-options`. The listing says it builds four things for proposals: quote tables, commercial options, milestone invoices and assumptions. So both items you mention are covered, quotes in table form and invoices by milestone, along with the commercial options and the assumptions that go into a proposal. It sits alongside five other components in the plugin, including ones that write marketing, digital, and events and field services proposals.